**How does the assistant-ui Managed Agents quickstart show a reply word by word without ending up with duplicated or mismatched text?**

The quickstart, a spreadsheet analyst in `managed-agents/assistant-ui` of the anthropics/claude-quickstarts repository, asks for previews when it opens the session's live event stream:

```
event_deltas: ["agent.message", "agent.thinking"]
```

While the model writes, the Claude Managed Agents session sends `event_start`, then `event_delta` text fragments, and finally the buffered `agent.message`, which is the complete message. The app's reducer, the pure function that turns the event log into assistant-ui messages, folds the fragments into the text part as they arrive. When the buffered event lands, the reducer reconciles the two. That works cleanly because a preview is always a verbatim prefix of its final message.